A bootcamp student has cloned a sample app and found that some functions are empty, so the chat doesn't work yet. In Anthropic's Research Desk workshop (`research-desk/` in anthropics/cwc-workshops, built on Claude Managed Agents), that is intended. The workshop is build-it-yourself: the interesting parts are left as numbered `TODO(workshop-N)` stubs, and each stub's comment spells out the exact shape to write. The workshop is divided into acts, and every act begins by filling in the stubs it needs and then running it. If she gets truly stuck, the finished versions of the stubbed files are in `solutions/`, where she can compare with the matching file or copy it over. If she follows along in Claude Code, she can type `/workshop`, which starts a bundled coach that makes or guides each change and explains it.